Claude Academy, at academy.claude.com, holds three kinds of learning material: use cases, tutorials and courses. Its "All resources" page, at academy.claude.com/all, puts every one of them in one place and counts 331 resources. Course entries on that page show a title, a short description, the number of lessons, the number of quizzes where a course has any, and the course length.